A cost spreadsheet for an agent that runs code needs only one row for time. With Claude Managed Agents at Anthropic's rates, two hours of `running` status come to $0.16 USD, and a second row for the code execution container's hours would overstate the bill, since those hours aren't billed separately. The row that covers the time is session runtime, priced at $0.08 USD per session-hour, which stands in for container-hour billing.